Counting phase events in order works today for Claude Managed Agents (beta) dynamic workflows, because the declared `phases` list currently covers the whole run and phases go singly, in sequence, never more than once each. That is present behavior and not an API guarantee. Robust clients cope with an empty list, overlapping open phases and a phase that starts without being listed. They also expect that a listed phase may never start, with nothing sent for it, in a completed run too. The dependable link from a phase's end to its start is `phase_started_id` on `workflow_run.phase_ended`.